Capturing a note while talking with Claude, and later finding, editing or removing it, maps onto five tool names. Creation is `nevis_create_note`, retrieval of one note is `nevis_get_note`, listing is `nevis_list_notes`, editing is `nevis_update_note`, and deletion is `nevis_delete_note`. These are the note tools of the Nevis MCP connector, the Claude marketplace listing that links Claude with the Nevis wealth management platform.